**I'm about to publish a Claude Code plugin and I personally use Bun. If a user doesn't have Bun, will Claude Code fall back to npm for the dependencies?**

No fallback happens. Claude Code runs the package manager for the lockfile it matched, taken from the user's PATH, and if that tool is missing it doesn't try the other lockfile. Because `bun.lock` is checked before the npm lockfiles, shipping both still selects Bun. To reach the most users, include an npm lockfile and let it be the match.

Which npm lockfile depends on distribution. If users get the plugin through an npm source, use `npm-shrinkwrap.json`, since npm leaves `package-lock.json` out of published packages.